`user.define_outcome`, `user.custom_tool_result` and `user.tool_result` are three Claude Managed Agents event types that skip the queued phase. They are processed on receipt and echoed back with the `processed_at` timestamp already populated. A UI that moves sent items from pending to acknowledged, and that assumes the first sighting always has `null`, will never clear for them. Treat a populated `processed_at` on first sighting as immediately acknowledged.